**Showing which thread is working and which has stopped**

A multiagent Claude Managed Agents session has several threads, and each can be running, idle, rescheduled or terminated. Those transitions arrive as `session.thread_status_running`, `session.thread_status_idle`, `session.thread_status_rescheduled` and `session.thread_status_terminated`. To explain why a thread stopped, read the `stop_reason` on the idle event. Don't infer multiple agents from seeing one of these, however: pausing at a session budget makes the primary thread of a single-agent session emit `session.thread_status_idle` too.